`stop_sequences=["</summary>"]` is an argument to `client.messages.create` in the Anthropic Python SDK. When the prompt has asked for output wrapped in `<summary></summary>` tags, this setting tells Claude to stop generating as soon as the summary is complete. It also trims the closing `</summary>` tag, so that tag does not appear in the returned text. The Claude Cookbook guide "Summarization with Claude" sets it on requests to `claude-sonnet-5-5`.

```python
response = client.messages.create(
    model="claude-sonnet-5-5",
    max_tokens=8192,
    messages=[{"role": "user", "content": prompt}],
    stop_sequences=["</summary>"],
)
```